**I'm new to all this and my embedded Zoom meeting on iOS isn't working. Does the Zoom plugin for Claude come with a quick list of things to check?**

It does. The `zoom-meeting-sdk-ios` skill, in the partner-built Zoom plugin of the anthropics/knowledge-work-plugins repository, links to `RUNBOOK.md`, which it describes as a "5-minute preflight and debugging checklist." For known problems, the skill also links to `troubleshooting/common-issues.md`.

Its "Start Here" list names other files that you can read for background. The lifecycle workflow is in `concepts/lifecycle-workflow.md` and the architecture is in `concepts/architecture.md`. An example of the join/start pattern sits in `examples/join-start-pattern.md`. Environment variables have their own reference, `references/environment-variables.md`, and `references/versioning-and-compatibility.md` deals with versioning and compatibility.